School and district leaders in US K-12 education who want every educator on their domain covered under accounts they manage centrally can do so at no cost. They get enterprise-level features such as single sign-on (SSO) and role-based access controls, along with a student data privacy agreement, K-12 terms, and Anthropic's statement that conversations are never used to train models. This is the Claude for Teachers plan for US K-12 schools and districts.